**Lifecycle walkthrough: four Python SDK calls from first upload to deletion**

A custom Agent Skill on the Claude API is a directory of instructions, scripts and resources, headed by `SKILL.md`. Its life runs through four operations.

```python
import anthropic
from anthropic.lib import files_from_dir

client = anthropic.Anthropic()

# 1. Create
skill = client.skills.create(files=files_from_dir("financial_skill"))

# 2. Add a version after editing the files
new_version = client.skills.versions.create(
    skill_id=skill.id,
    files=files_from_dir("financial_skill"),
)

# 3. Run that exact version
response = client.messages.create(
    model="claude-opus-5-6",
    max_tokens=4096,
    container={
        "skills": [
            {"type": "custom", "skill_id": skill.id, "version": new_version.id}
        ]
    },
    messages=[{"role": "user", "content": "Use updated Skill"}],
    tools=[{"type": "code_execution_20250825", "name": "code_execution"}],
)

# 4. Retire
client.skills.delete(skill_id=skill.id)
```

**Create.** The helper `files_from_dir`, imported from `anthropic.lib`, uploads a directory. The response's `id` identifies the Skill and is what later requests supply as `skill_id`.

**Version.** `client.skills.versions.create` takes the Skill's ID and the entire directory again, through the same helper.

**Run.** Two different IDs appear in the `container` entry. `skill_id` picks the Skill, and `version` picks one snapshot of it by using the `id` that the version call returned. Writing `"version": "latest"` there selects the newest version instead. The `code_execution_20250825` tool, named `code_execution`, has to be present in both cases.

**Retire.** `client.skills.delete` removes the Skill together with every one of its versions, including the version pinned in step 3. Any API key with access to the workspace can delete any custom Skill uploaded to that workspace.